**Getting the subagent ID and transcript in a TypeScript hook**

*Claude Agent SDK, TypeScript. SubagentStop callback. How do I get at which subagent finished and where its transcript is?*

Cast the callback's `input` to `SubagentStopHookInput`, exported by `@anthropic-ai/claude-agent-sdk`. The cast gives you the subagent-specific fields: `agent_id` holds the subagent's ID, `agent_transcript_path` holds the path to its transcript, and `stop_hook_active` is there as well.

```typescript
import { HookCallback, SubagentStopHookInput } from "@anthropic-ai/claude-agent-sdk";

const subagentTracker: HookCallback = async (input, toolUseID, { signal }) => {
  const subInput = input as SubagentStopHookInput;
  console.log(`[SUBAGENT] Completed: ${subInput.agent_id}`);
  console.log(`  Transcript: ${subInput.agent_transcript_path}`);
  console.log(`  Stop hook active: ${subInput.stop_hook_active}`);
  return {};
};
```

Python callbacks read the same three fields from `input_data`, as `input_data['agent_id']`, `input_data['agent_transcript_path']` and `input_data.get('stop_hook_active')`.